**Q: New to Claude Approvals here. I wrote a custom classifier in one repo and three other teams want it. Where should it live, and how do they point at it?**

Put it in the config repository, the one that holds your organization policy. Save the classifier in that repository's `.claude/classifiers/<name>/` folder and merge it there before anyone refers to it. The other teams then write `org/<name>` in their own `.claude/approvals.yml` files. A classifier is something a condition in a policy can read, and the organization policy itself can reference this one as `repo/<name>`.

When you retire a shared classifier, have each repository remove its `org/<name>` references before you delete the folder. Otherwise Claude Approvals refuses the policy files that still name it.